The `budget` field of a Claude Managed Agents deployment object (`BetaManagedAgentsDeployment`, beta) reports the spend ceiling for the deployment's sessions in this shape:

```json
"budget": {
  "max_list_cost": {
    "amount": "2500",
    "currency": "USD"
  },
  "type": "limit"
}
```

Its `type` is `"limit"`, and `max_list_cost` holds an `amount` and a `currency`. The `amount` is a string counted in cents, so the `"2500"` shown here means $25 and not $2,500.